**Q: New to this. I need to write code that calls Remote.com's API and I don't know which endpoint I want. Which skill in the Remote.com plugin helps?**

Look at remote-api-integration. Within the Remote.com plugin for Claude Code, it is the skill for building integrations that call the Remote.com REST API (developer.remote.com), an API for global HR, payroll and EOR (employer of record). Finding the right endpoint or scope is one of its listed uses, which fits your situation. The skill is also meant for reading an endpoint's contract and for calling REST endpoints. Getting access tokens is handled by a separate skill in the same plugin, remote-api-auth.